**Q: Shared context and a changing question in one user message. How do I cache only the context with the Claude API?**

Split the user message's `content` into two text blocks, and put the prompt caching breakpoint, `cache_control`, on the first one alone. The JSON request shape is:

```json
"messages": [{"role": "user", "content": [
  {"type": "text", "text": "<shared context>", "cache_control": {"type": "ephemeral"}},
  {"type": "text", "text": "<varying question>"}
]}]
```

The first block holds the material that stays identical between requests, so the cached prefix ends there. Leave the second block unmarked, because the question differs every time. A marker placed only at the end would produce a separate cache entry per request, and none would be read.